Halfway through linking his medical records to Claude, Walt, a retired machinist, is asked for a selfie and a photo of his ID. He expected only a password prompt and pauses, unsure where those images end up.

This step is a required part of the HealthEx connector, which is offered to Claude Pro, Max, and Ultra users in the United States. Before any clinical records are retrieved, two things must happen: identity verification powered by CLEAR, and explicit consent that Walt can later revoke. The check uses biometrics and a government ID to ensure that he alone gets access to his own health data.

HealthEx uses CLEAR to confirm who he is, but it does not share biometric data or ID information with Claude. Walt can finish the verification and move on to the consent step.